**I've been writing encryption code against DOCA on a ConnectX card, and I figured the doca-aes-gcm skill in Claude's NVIDIA DOCA plugin was only for BlueField DPUs. Am I out of luck?**

No, ConnectX is covered. The Claude marketplace listing for the NVIDIA DOCA plugin says the `doca-aes-gcm` skill is meant for hands-on DOCA AES-GCM work on either a BlueField DPU or a ConnectX NIC. The work it names includes configuring the encrypt and decrypt tasks and querying the capability calls, which the listing writes as:

```
doca_aes_gcm_task_encrypt
_task_decrypt
doca_aes_gcm_cap_*
```

Here `_task_decrypt` is the listing's shortened name for the decrypt counterpart of `doca_aes_gcm_task_encrypt`, and `doca_aes_gcm_cap_*` is a wildcard for the names that start with that prefix.